Having customers on the safeguards beta doesn't let a staff-side admin connect the organizations alone. If your admin role covers only the organization where employees use Claude, find a colleague who is an admin of both it and the organization carrying customer traffic, and ask them to link it. The link is permanent. Afterward, you can configure things yourself in the Claude Console. This rule for Enterprise Frontier Safeguards (EFS) requires the linking person to be an admin of the customer-traffic organization and of each organization linked to it.